**Q: Where do skills and memory stores actually live when a Claude Managed Agents session uses a `self_hosted` environment? Do I have to host them?**

Anthropic stores both, and your sandbox gets only a copy for the session. The copy arrives as part of the queue flow. In this beta feature, a `self_hosted` environment behaves as a work queue, and you serve it with an environment worker, a process on your own infrastructure:

1. Creating a session that targets the environment makes Anthropic enqueue it as a work item.
2. The worker claims that item and downloads the agent's skills and the session's memory stores.
3. Claude, running on Anthropic's side, requests tool calls. The worker executes each one locally and posts the result back.

Your host runs tools, and the model stays with Anthropic.